**How `enabledPlugins` sources merge**

`enabledPlugins`, the Claude Code setting that says which plugins should be on, is merged key by key across its sources. For each plugin id, the value comes from the highest-precedence source that mentions that id. A source that doesn't mention the id leaves the lower-precedence value in effect. Precedence runs, lowest to highest: `--add-dir`, `user`, `project`, `local`, `flag`, `managed`.